**Briefing: the sox-testing skill in Anthropic's Finance & Accounting plugin**

Anthropic's GitHub repository anthropics/knowledge-work-plugins includes a Finance & Accounting plugin, designed primarily for Cowork, Anthropic's agentic desktop application, though it also works in Claude Code. One of its skills, sox-testing, supports SOX 404 work on internal controls over financial reporting. It generates sample selections, creates testing workpapers, documents control assessments and supplies testing templates.

**When it applies.** The skill's description names four situations: planning quarterly or annual SOX 404 testing, pulling a sample for a control (revenue, P2P, ITGC or close), building a testing workpaper template, and evaluating and classifying a control deficiency. P2P means procure-to-pay, and ITGC means IT general controls.

**How it is called.** The SKILL.md file gives this usage:

```
/sox <control-area> <period>
```

Its argument hint is `<control area> [period]`. The period is the testing period, written in forms such as `2024-Q4`, `2024` or `2024-H2`.

**What it does first.** The workflow opens with four steps:

1. Identify the controls to test.
2. Determine the sample size.
3. Generate the sample selection.
4. Create a testing workpaper for each control.

**Limits.** The skill assists with SOX compliance workflows but does not provide audit or legal advice. Qualified financial professionals should review every workpaper and assessment it produces before any of them is used in audit documentation.